**Q: Our staff keep mixing up the MCP connectors we push to Claude Desktop. Any way to put a logo on them?**

Yes, in third-party (3P) deployments. Claude Desktop v3.1623.0 (2026-10-20) added an optional `icon` to entries in `managedMcpServers`, the setting that holds managed MCP (Model Context Protocol) servers. It works for both remote and local entries, and the app shows the image so that users can tell connectors apart.

The value is the image itself, embedded as a base64 `data:` URI. Only PNG and JPEG are accepted, and the URI can be at most 4,096 characters long, so the image has to be very small. Entries without an `icon` are still valid, since the field is optional.